Asking a question about latency should not result in modified files, while asking for speedups should not trigger a second round of permission seeking. The first group includes requests for links, "change nothing" and a subcommand typed with no text after it, all of which yield a described diff that is offered to the user. The second group, such as "make it faster" or a specific idea, leads to uncommitted working-tree edits that are separately revertible, applied singly or as individual patches. This split is how the claude-api skill's `/claude-api latency-optimize` workflow treats Claude API projects.